Halfway through a long reply about a wedding seating plan, Mei notices that she gave Claude the wrong guest count. She wants her correction to take over immediately, without sitting through a plan built on a bad number.

Claude Desktop v1.52386.0 (2026-09-10) gave her two ways to do that. It changed messages sent while Claude is still replying: they waited in the conversation, looking like sent messages, and the first waiting message offered Send now. Choosing Send now stops the current reply and sends that message next. The quicker route is Cmd/Ctrl+Enter, which sends a message right away and interrupts the current turn. If Mei only has a follow-up question that can wait, she sends it normally and leaves it waiting in the conversation.